**My inbox is a disaster and I'm the whole front office. Is there something in Claude that can triage it? I'm on Microsoft 365, not Gmail, if that matters.**

Try `inbox-manager`, a skill in Claude's Small Business plugin, which needs a Pro, Max, Ultra, Team or Enterprise plan. It sorts your inbox, tells you what needs you and drafts replies in your voice. Being on Microsoft 365 is fine: the tools `inbox-manager` uses are Gmail, Google Calendar, Microsoft 365, Notion and Slack. The replies are drafts that Claude shows you before anything sends. To run it, type `/` in the chat bar and pick it, or ask Claude in plain English to sort your inbox.